**Owkin connector and Pathology Explorer**

The Owkin connector in Claude for Life Sciences powers Pathology Explorer, an AI agent from Owkin. Pathology Explorer transforms H&E pathology slides into insights that can be queried. Those insights are meant for drug discovery and development as well as for clinical research. Owkin is listed among Claude's connectors for scientific research and discovery.